External training programs tend to work less well than in-house advisers when an organization expands agentic coding, in Anthropic's assessment. Internal champions know the organization's pain points, understand its specific environment and can draw relevant examples from actual projects. Anthropic therefore recommends that the original pilot group become advisers as usage grows, holding workshops, producing educational content and serving as a resource for colleagues. The article "How to scale agentic coding across your engineering organization" calls this step scaling through internal expertise.